**Is a 404 proof that my project was deleted?**

*My last Compliance API Delete project call timed out on a Claude Enterprise project in the new projects experience. Get project details now returns 404, so it's deleted, right?*

Not necessarily. A 200 from the delete means the project is gone. Without one, call Get project details using a key that has the read scope and covers the project's organization, and interpret the result this way:

| Result | Meaning |
| --- | --- |
| The project | It is not deleted yet. |
| 404, when a read such as List projects returned the project just before the delete | It is usually gone. |
| 403, or any other 404 | The response doesn't show whether it is gone. |

Your 404 carries weight only if that earlier read returned the project.